Sana, a site reliability engineer, pasted a long stack trace into the box where she describes new jobs for Claude Code. The text collapsed into a short placeholder, and when she pasted again hoping to see it in full, an older version gave her a second placeholder.

That box is the dispatch input of agent view, the research-preview screen opened with `claude agents` for starting and tracking background sessions, which run without a terminal attached. In Claude Code v2.1.207, pasting the same text again in the dispatch input began expanding the collapsed `[Pasted text #N]` placeholder instead of adding another. For Sana, the second paste revealed the trace so she could check it before dispatching.

The release improved labels as well: a background session that got its name by accepting a plan began showing that name on its row.